A product analyst asks his agent to inspect the actual columns in his Rill project's data, but the live connection is unavailable because nothing is running on his laptop to answer. The Rill plugin from the Claude marketplace connects to a local Rill Developer server via MCP, the Model Context Protocol. Through that link it provides live project status, SQL queries and data profiling. The condition is explicit: the MCP integration requires a running Rill Developer server on localhost:9009. His fix is to have the Rill Developer server running at localhost:9009 before relying on those live features. With the server up, he can try a profiling request like the listing's example, "Profile the columns in my events model and suggest dimensions".